**Can an effort change be backdated into history?**

*An empty system message that just sets the effort level supposedly fits anywhere. So can I splice one into turn two of a conversation I've already sent to Claude?*

No. In the Claude Messages API, an effort-only message has looser placement rules, but one limit remains: it goes after everything already sent. Append it at the end of the history rather than inserting it earlier.

The looseness concerns its neighbors. A `system` message with empty content that only sets the effort level renders nothing at its position, so it can be the first entry in `messages` or follow any kind of turn. A system message holding `text`, `tool_addition` or `tool_removal` blocks can do neither. If such a message sits directly next to yours, the stricter rules cover both.